Regular expressions run the inbound mailbox of a video-conferencing startup: one pattern hunts for addresses, another for the word "demo." They break whenever a prospect phrases things differently.

Extraction of this kind is a fit for structured outputs on the Claude API, which make Claude's response follow a JSON schema. The developer lists the wanted fields and sends them in `output_config.format` with `"type": "json_schema"` and this `schema`:

```json
{
  "type": "object",
  "properties": {
    "name": {"type": "string"},
    "email": {"type": "string"},
    "plan_interest": {"type": "string"},
    "demo_requested": {"type": "boolean"}
  },
  "required": ["name", "email", "plan_interest", "demo_requested"],
  "additionalProperties": false
}
```

Suppose the email says that John Smith (john@example.com) is interested in the Enterprise plan and wants a demo next Tuesday at 2pm. Asked to extract the key information, `claude-opus-5-6` returns JSON like this, placed in the response's text content block:

```json
{"name": "John Smith", "email": "john@example.com", "plan_interest": "Enterprise", "demo_requested": true}
```